`client.beta.sessions.create()` in the Python SDK accepts a `resources` array, and each file entry in it mounts an uploaded file into the sandbox of the new Claude Managed Agents (beta) session. An entry has `"type": "file"`, the `file_id` from the Files API upload, and optionally a `mount_path`. (Sessions on Amazon Bedrock get files without the Files API.)

```python
session = client.beta.sessions.create(
    agent=agent.id,
    environment_id=environment.id,
    resources=[
        {
            "type": "file",
            "file_id": file.id,
            "mount_path": "/data.csv",
        },
    ],
)
```